Each time a wedding planner presses Refresh in a desktop app, the latest seating file should come down from Claude Platform and overwrite the copy in the project folder. The current Java code reads bytes in a manual loop and deletes the old copy first.

The Anthropic Java SDK returns a downloaded file as a binary `HttpResponse`, and its body can be handed straight to `Files.copy`. The response is opened in try-with-resources, and `StandardCopyOption.REPLACE_EXISTING` takes care of the earlier copy. In this code, `params` holds the download request's parameters and `path` is the destination on disk.

```java
import com.anthropic.core.http.HttpResponse;
import java.nio.file.Files;
import java.nio.file.Paths;
import java.nio.file.StandardCopyOption;

try (HttpResponse response = client.files().download(params)) {
    Files.copy(response.body(), Paths.get(path), StandardCopyOption.REPLACE_EXISTING);
} catch (Exception e) {
    throw new RuntimeException(e);
}
```

The read loop and the delete step are both replaced by that single copy call.